**Reference: the tools and data in the Granted plugin for Claude**

Granted is a grant-discovery plugin that is added to Claude from the Claude marketplace. Its listing names five tools:

```
search_grants
get_grant
search_funders
get_funder
get_past_winners
```

Two of the names refer to grants, two refer to funders, and the last, `get_past_winners`, refers to past winners. Two of the five begin with `search_` and three begin with `get_`.

Alongside the tools, the listing describes three kinds of information that a user can work with.

*Grant opportunities.* Granted claims to search virtually every grant opportunity in existence, across federal, state and private foundation grants. Queries are written in natural language.

*Foundations.* The listing says users can research 133,000 US foundations. For these it offers IRS 990 financials and key officers.

*Awards.* According to the listing, users can analyze 7 million federal award records. The stated purpose of that analysis is to see who is actually winning.

The two figures measure different things: 133,000 is a count of US foundations, while 7 million is a count of federal award records. Both numbers are Granted's own, as given on its marketplace page.